**Q: Most APIs I've integrated have a free tier for low volume. What's the cap on the free tier of the Claude API?**

No cap exists, because the Claude API has no free tier at all. Anthropic doesn't offer a self-serve trial either, meaning a trial that you could switch on by yourself, and new accounts come without free credits. Trials are something to raise with the sales team: if you're evaluating the Claude API for enterprise use, reach out at claude.com/contact-sales and ask about one. Otherwise, you can buy credits on the Claude Console's Billing page (minimum $5 USD) or claim the monthly API credits included with a Claude Max, Ultra, or Team plan.